Keeping a stopped agent's history for later review calls for archiving, which retains that history while refusing new events. Discarding everything calls for deletion, which takes away the session's record, events, and sandbox with no way back. For Claude Managed Agents (beta) on Claude Models on Google Cloud (Anthropic managed), neither choice is available while the session is running. A cleanup script should send `user.interrupt` first and hold off on either action until the session reaches `idle`.